At a robotics startup, both staff and automation hand out workspace access to bots. The engineering manager wants the provisioning log to show who made each grant, and the team has been typing names into a comments column by hand.

The Claude API reports this in the `BetaServiceAccountWorkspaceMember` object, which the beta Add Workspace To Service Account method (`POST /v1/organizations/service_accounts/{service_account_id}/workspaces`) returns. Its `created_by_actor_id` field holds the tagged ID of the actor who created the membership. The prefix separates the two cases: the value has the form `user_...` for a user or `svac_...` for a service account.

The field's type is string or null, so the logging code has to handle an empty case before it inspects the prefix, for instance by writing "unknown" in that column.